**`dataLabelPosition` and secondary axes in `pptxgenjs`**

`dataLabelPosition` on a stacked bar or column chart must be `ctr`, `inEnd` or `inBase`, according to Anthropic's `pptx` skill (anthropics/skills on GitHub); `outEnd` corrupts the file. The skill gives a second chart warning for `pptxgenjs`. A combo series using `secondaryValAxis`/`secondaryCatAxis` needs both `valAxes` and `catAxes` on the chart options, two entries each. Without them the library writes axis ids it never declares, and PowerPoint discards that chart and reports the file as corrupt. Supplying only `valAxes` is not enough.